**Keeping vendored code comparable with upstream**

Comparing the Anthropic SDK for Python's copy of httpx-aiohttp with the upstream library is meant to remain easy. For that reason the SDK does not run its own linter or type checker over the copied files, which back `DefaultAioHttpClient` with an aiohttp transport. A contributor who wants to see where the exclusion is configured should open `pyproject.toml` and look at the `_vendor` entries.